Putting "Log in with Claude" and the Claude logo on a sign-in screen means using Claude's name and mark, so a developer needs to know what use is allowed. For the Claude sign-in button of Claude Platform OAuth, a prerelease Beta Service whose behavior may change, the answer is in the Linked Identity Terms. Their address is https://www.anthropic.com/legal/linked-identity-terms.